# Worked example: two tasks at once in the Claude Desktop Code tab

Priya is fixing a login bug on her Mac in a local session named auth-fix. A session is one conversation in the Code tab of Claude Desktop, independent of the others and holding its own context. She also wants to refactor a reporting module.

**Starting the second task.** She presses **Cmd+N** (Ctrl+N on Windows), which does the same as clicking **+ New** or **New session** in the sidebar. Both sessions now run in parallel, and **Ctrl+Tab** and **Ctrl+Shift+Tab** move her between them.

**Watching both.** From the refactoring session she holds **Option** (Alt on Windows) and clicks auth-fix in the sidebar, and the two appear side by side. Right-clicking the session and choosing **Open in**, then **Split view**, gives the same result. Had she wanted auth-fix in a separate window, she would have held **Cmd** (Ctrl on Windows) while clicking, or chosen **Open in**, then **New window**.

**Swapping a pane.** The auth-fix pane opened last, so it has focus and the other pane is dimmed. To show a third session in place of the refactoring one, she clicks inside that pane to focus it and then clicks the third session in the sidebar. **Cmd+Ctrl+W** (Ctrl+Alt+W on Windows) removes the focused session from the split.

**Asking Claude instead.** The next day, in a local session, she types "Open auth-fix in split view." Her app is v8.23656.0 or later, which this request requires, and the target may be a local or SSH session. An approval card may appear first, depending on permission modes. She had quit Desktop in the middle of an auth-fix turn, and that turn resumes when Claude opens the session, in auth-fix's own permission mode, just as it would had she opened it herself.